**The thumbs-down button in Claude Tag**

The thumbs-down button is one of two rating buttons, next to thumbs-up, that appear on some of Claude's replies when you use Claude Tag in Slack. Selecting it does more than rate the reply: Claude mutes the thread and stops posting in it. Claude then leaves a notice in the thread that starts with `:mute: Claude is muted in this thread`. The button is different from an emoji reaction. Adding 👎 as a reaction to one of Claude's replies leaves the thread unmuted.